A wrong pairing of AWS account and Anthropic organization can't be reversed by you, which is why the choice deserves attention before Amazon Bedrock zero data retention (ZDR) setup for your customers. The test is the same up front and during troubleshooting: where are the user profiles? An account found linked elsewhere is fixable with a new AWS access request and a sign-in to that organization if it has the profiles; otherwise, your Anthropic account team steps in. The correct target is the organization on the Claude API holding your user profiles.